**Where did my server get that base URL?**

*After I brought up the previous release of self-hosted Claude Managed Agents with Docker Compose, the server's model calls used the `ANTHROPIC_BASE_URL` I'd exported earlier for an unrelated experiment. How is that possible?*

Compose picked it up from your terminal. When `ANTHROPIC_BASE_URL`, `ANTHROPIC_API_KEY` or `ANTHROPIC_AUTH_TOKEN` is set in the terminal where you run Compose commands, Compose passes the value to the server, and the server uses it for model calls.

Clear all three in that terminal before running Compose commands:

```bash
unset ANTHROPIC_BASE_URL ANTHROPIC_API_KEY ANTHROPIC_AUTH_TOKEN
```

This is part of setting up the terminal for a redeploy of the old release, and it comes before you stop the new stack or start the old one.